Marta, a front-end developer, installed a Claude Code mod that is supposed to draw a moving light behind her conversations in the Desktop app's Code tab. All she gets is a flat, still picture. A mod is a plugin that changes Claude Code's interface, and an animated backdrop is a `Shader` element wrapped around an `Svg`; when the shader can't run, only the `Svg` shows.

Reduced motion is the first thing she should check, because it keeps any shader from running. If Marta doesn't need reduced motion, she makes two changes: she turns it off in her system settings, and in the Desktop app she opens **Settings > General** and sets **Motion** to **System**. If reduced motion was already off, the cause lies elsewhere, such as in the shader file or the `Svg` content. `Shader` requires Claude Code v2.1.326 or later in the Code tab.